**Q: Since websites run on a desktop anyway, isn't Claude's computer use tool the obvious choice for automating an online booking flow across three tabs?**

The browser use tool is the closer fit. On the Claude API, choose it over computer use when the whole task happens inside webpages, such as filling forms, reading page content or working across tabs. Besides clicking and typing, Claude can call page-aware member tools (the individual tools inside the browser toolset), including `read_page`, `find`, `form_input` and `get_page_text`. These let it act on element references in addition to pixel coordinates. Computer use works from screenshots with mouse and keyboard actions, and it is meant for cases where nothing narrower fits.

```json
{
  "tools": [{ "type": "browser_toolset_20260801" }]
}
```